**Where can a Claude Tag setting's value come from? I'm tracing why a channel behaves the way it does.**

Look at three levels, each also called a Claude Tag scope. From nearest to broadest, they are:

1. The channel
2. Its workspace
3. Your organization's Slack defaults

The Claude Tag API (beta, Claude Enterprise only) can update the first two. The Slack defaults can't be changed through the API. An organization owner edits them in claude.ai, mostly on the **Slack** page. Two kinds of channel can have one more level: a code channel, which is a channel started from another channel, and a channel shared across a Slack Enterprise Grid. Check whether yours is one of those before you stop tracing.